Marta builds small web apps on her laptop and keeps hitting the same wall: things that run fine locally cannot be reached by anyone else, and outside services cannot send events to her machine. She wonders whether something she can add to Claude covers this kind of work.

Ngrok Agent Skills fits her need. It is a plugin listed in the Claude marketplace at claude.com/marketplace/plugins/ngrok-agent-skills, and its listing describes its purpose in one line: "Expose local services, route and secure traffic, receive webhooks, and more." Both of Marta's problems appear in that description, since exposing a local service makes her app reachable and receiving webhooks lets providers deliver events to it. To get the plugin, she opens the marketplace page and uses its "Add to Claude" link, which opens in a new tab.